Tomás automates onboarding for a catering company, and his nightly script prepares each event's Slack channel for Claude. Some nights the script crashes halfway and he reruns it, and some channels were already arranged by a manager by hand. He worries about errors or duplicates.

The Set Up Slack Channel endpoint for Claude Tag, a beta part of the Claude API, is safe to repeat:

```
POST /v1/organizations/claude_tag/slack_channels
```

It sets a Slack channel up for Claude Tag and returns the channel along with its identifier. When the channel is already set up, the call returns the existing channel. That holds however the earlier setup happened: in claude.ai, through Claude's first use in the channel, or by a previous request. Tomás can rerun his script over the whole batch and read each channel's identifier from the response, without first checking which ones are already done.